The Admin API and Claude Managed Agents are both reachable through Anthropic's client SDKs, the same packages that act as general-purpose Claude Messages API clients. Claude Managed Agents runs agents in Anthropic's managed infrastructure, and the SDKs cover it. For the Admin API the coverage is partial: the SDKs include most of it, and some of it falls outside them. The client SDKs exist for Python, TypeScript, C#, Go, Java, PHP, Ruby, and Rust (in beta).